**Decision guide: which Kowalah skill fits the problem?**

The Kowalah plugin in the Claude marketplace includes skills for marketing team leaders, and each skill's description is framed around a question or need. Matching the problem to the skill works as follows.

**You don't know what buyers see before they contact you.** Choose buyer-enablement-tools. It deals with what buyers find and use before talking to the company and with what they can be given to make the case internally. It runs a buyer experience audit of what AI assistants, search, review sites and communities say.

**You need a campaign that moves pipeline.** Choose campaign-planning, which covers the audience, message, channels, cost, division of work and how to tell whether it worked. If the project is an event, this is the wrong skill, and its description points to `event-programme` instead.

**Customers may be about to leave.** Choose churn-reduction. It helps with keeping and growing customers alongside customer success, including spotting those at risk and acting in time.

**All content passes through you.** Choose content-production, which addresses the path from brief to draft, review, approval, publishing, reuse and measurement.

**You lack case studies, references or reviews.** Choose customer-advocacy, which concerns finding happy customers, asking at the right moment, getting approval and producing the story.

**Nobody has recently asked customers why they bought.** Choose customer-interviews. It supports a standing programme of interviews by persona on why people buy, expand, renew and leave.

The last four skills are each described as able to run, improve or set up the process in question.